A genealogy startup estimates its Claude spend by counting the family-record entries it saved, and the estimate runs slightly under the real bill. One source of such a gap is a response that costs money but yields nothing to save. The startup extracts records with structured outputs on the Claude API, where a JSON schema defines the reply. On models later than Claude 5.5, the rare response that fails to match can end with `stop_reason: "schema_enforcement_failed"`, and that response is billed.

What it holds may be worthless: `content` can be empty, and the JSON can be absent or stop partway. The cost model should count these responses as well as saved entries. The parsing code should check the stop reason first and read JSON only at `end_turn`, never assuming that a billed response contains a record.